`update-runtime-env` is a Makefile target in the archived riv2025-long-horizon-coding-agent-demo, run as:

```bash
make update-runtime-env
```

The project's CLAUDE.md warns that it replaces all environment variables. If a new variable is added to the `launch` target but not to `update-runtime-env`, the next update wipes it. This behavior was the root cause of the project's issues #5 to #13, in which `CLAUDE_CODE_USE_BEDROCK` was missing.